`/math-proof:siege`, the multi-agent skill in Anthropic's math-proof plugin for Claude Code, takes dozens of sub-agent runs, and well over a hundred if all fourteen rounds run. The README therefore advises subscription users to check `/usage` before starting. With an API key, adding `--max-budget-usd <amount>` to the unattended `claude -p` command stops the run once that amount has been spent, and giving the command again resumes it. The `--dangerously-skip-permissions` flag belongs only in a disposable container or VM, as a non-root user.

```
claude -p "/math-proof:siege problem.md" --model claude-opus-5-5 --effort high \
  --dangerously-skip-permissions --max-budget-usd <amount>
```